Going from one threat indicator to the entire adversarial network behind it, in minutes, is the capability that a claude.com webinar description attributes to a cyber investigator running on Claude. The company that built this investigator is Outtake, and the tool is called the Recon Agent. The claim about its speed and reach comes from the description of the webinar that presents the agent.